**Locating oversized images in a Claude Messages API request**

To find which images caused an `image_dimensions_too_large` error, a developer reads a list of dotted positions in the error details of the Claude Messages API. All images over the limit appear, nested ones too, and the sequence matches the order of sending. An image inside a `tool_result` block gets a longer entry than one at a position such as `messages.0.content.1`. The field holding the list is `paths`:

```json
{ "paths": ["messages.0.content.1.content.0"] }
```